**Q: Claude's web fetch tool is ZDR eligible and my calls work fine. So it's safe for PHI under our BAA?**

No. Eligibility for zero data retention (ZDR) and coverage under your Business Associate Agreement (BAA) are separate questions. In the Claude API eligibility tables, the web fetch tool is "Yes" for ZDR but "No" for HIPAA, and the HIPAA Implementation Guide lists it as not covered.

Working calls prove nothing about coverage, because a ZDR arrangement doesn't block a feature like this one. Before sending protected health information (PHI) through any feature, look it up in the HIPAA Implementation Guide at https://trust.anthropic.com/resources in addition to the eligibility tables. Your signed BAA remains the official record of which features are covered.